Four or more hours saved per month was the result for half of the surveyed users, while a further 30% put their savings at two to three hours. Among the health and measurement staff who responded, all said they were working more efficiently. The numbers come from feedback surveys conducted for the International Rescue Committee's pilot of Claude-built health data dashboards.